A Premium seat on the Claude Team plan includes every feature of a Standard seat and adds significantly more usage. That extra capacity makes it a good fit for power users with demanding workloads. Seat types can be mixed within a single organization, so Premium seats can go to the members who need more usage while everyone else stays on Standard seats.